**How to set up claude-tag-oncall so that new incident channels start with context**

The claude-tag-oncall plugin adds oncall skills to Claude Tag (@Claude in Slack). These steps prepare it for one team.

1. **Have a workspace admin connect the tools.** The plugin's README says Claude's tool access comes from agent connectors, connections an admin creates once under Claude's own identity. They work in every channel and session. For any tool left unconnected, Claude relies on what people paste, export, or link.

2. **Run setup in the team's monitoring channel**, the standing channel where its alerts land. Asking "@Claude set up oncall" runs the `oncall-init` skill. The channel should be public, because from a private one the oncall memory is read-only and setup asks you to move. The skill guides you through the process, checks which tools Claude can reach, and learns how your team's oncall works.

3. **Let setup save the team's section.** Claude Tag rereads its notes at the start of every conversation. It keeps one set per channel and one shared set for the workspace, and `oncall-init` saves into the shared set, so every channel starts from the same oncall memory.

4. **Repeat once per team.** Each team runs `oncall-init` in its own monitoring channel. A run appends that team's part and never overwrites another team's.

5. **Do no manual setup in incident channels.** The moment Claude lands in a new one, `incident-init` brings in the oncall memory, picks the matching team's section, and posts one short message. If the channel was plainly opened for a live outage, the skill hands straight to the investigation unprompted, and responders find a briefing on what broke, why, and a proposed fix that waits for a person to confirm.